**Anthropic's cost optimization cookbook as a stepwise experiment**

The cost optimization cookbook, at platform.claude.com/cookbook/cost-optimization-cost-optimization, is a runnable notebook for the Claude API. It starts from a working agent and applies cost levers to it one at a time. After every step it reports cost per task, which shows how much the lever just added changed the agent's spend. The levers are the ones described in Anthropic's guide to optimizing for cost and intelligence on the Claude Platform.